For Claude on Microsoft Foundry, a PHP application supplies a key and a destination. The key belongs in `ANTHROPIC_FOUNDRY_API_KEY`. The destination is given as a `baseUrl` or as a `resource`, and one of the two must be present. Since the Anthropic PHP SDK makes the Foundry client's constructor private, `new` is not usable, and the client comes from `Foundry\Client::fromEnvironment`:

```php
use Anthropic\Foundry;

$client = Foundry\Client::fromEnvironment(baseUrl: 'https://<resource>.services.ai.azure.com/anthropic/v1');
```